Reading that a workspace keeps EFS requests apart from the rest can mislead a team that serves Claude from Google Cloud. That description applies to Claude Platform, the setting most EFS material assumes. For a platform offering Enterprise Frontier Safeguards (EFS, in beta) on Claude Models on Google Cloud (Google managed), the dividing line is the Google Cloud project, so its own traffic and end customers without EFS go through other projects.